**I keep seeing "intent.md" in Anthropic's AI-native SDLC playbook. What is that file?**

It is the document that starts the software development process in the playbook, which is published on Claude Academy. SDLC stands for software development lifecycle, and intent.md is a proto-spec: an early specification written in Markdown. The file says what is wanted, why it is wanted, and under which constraints, and it says so in the terms of the originator, meaning the person who had the idea. People can read it, it lives under version control, and the next stage of the process can consume it immediately.